**A line in the transcript that nobody said**

Lucía builds a transcript viewer for a hotel concierge agent running on Claude Managed Agents (beta). Her viewer sorts entries into two columns, guest and agent. Partway through one conversation an instruction-like entry appears, and her fallback logic shows it as if the guest had typed it.

The entry is a system message event, `BetaManagedAgentsSystemMessageEvent`, one of the events returned by `GET /v1/sessions/{session_id}/events/stream`. It is a mid-conversation system message: it carries system-role content, and that content is appended to the session as a `role: "system"` turn.

It is therefore neither a user message nor an agent response, each of which has its own event. Lucía should add a third display style for system turns and place each one at the point in the conversation where it arrived.